Whichever round happened to run last is not automatically the code that ships from an eval hill-climb on a Claude-powered app. The code is set to the variant with the winning test score. Two files are then refreshed for the last time: `narrative.md` is rewritten, and after it `report.html` is rebuilt, in full or lite form. These three actions open the report-and-hand-back stage that follows the final round of running the eval, changing the app and rerunning.